**Watching an iPhone app get tested**

Amara builds a recipe app for iPhone. After each change from Claude Code she launches the simulator herself, taps through the screens, and pastes screenshots back into the conversation. She wants Claude to run the app while she watches.

Claude Code supports this in both of its interfaces, by different means. In the Code tab of Claude Desktop, an iOS Simulator pane opens automatically, and Amara can watch Claude run and test her iOS app there.

The Claude Code CLI drives the iOS simulator via computer use, the feature that lets Claude control apps and the screen. In the CLI, computer use is enabled via `/mcp` on macOS. If Amara prefers to see the simulator inside the same app as her session, the Desktop Code tab fits; if she stays in the terminal, she enables computer use first.